The Skills setting for a Claude Team or Enterprise organization gains wider reach on November 30, 2026. From that date, if Skills are disabled, plugins are blocked in the Claude Desktop app too, and they stop working in Claude Cowork and the Code tab. The reason is that skills become packaged into plugins. Claude web and Claude Code already block plugins when Skills are off, so the change brings Claude Desktop in line with them.